`Anthropic\Beta\Agents` and `Anthropic\Beta\Sessions` are two namespaces of the Claude PHP SDK that hold beta parameter classes for Claude Managed Agents. The first contains the toolset, permission policy, web tool config and MCP classes used when defining an agent. The second contains `BetaManagedAgentsAgentParams`, the reference to an agent that is passed when a session is created.

```php
use Anthropic\Beta\Agents\BetaManagedAgentsAgentToolset20260401Params;
use Anthropic\Beta\Agents\BetaManagedAgentsAutoPolicy;
use Anthropic\Beta\Agents\BetaManagedAgentsMCPToolsetParams;
use Anthropic\Beta\Agents\BetaManagedAgentsWebFetchToolConfigParams;
use Anthropic\Beta\Sessions\BetaManagedAgentsAgentParams;
```